"Service account" is the Claude Console term for an identity that stands for a program instead of a person. Service accounts are held in a Claude Console organization, the kind used to build with the Claude API. Code acts as a service account in two cases: when it uses Workload Identity Federation, and when it uses a service account key.